Allowing a host and adding repositories are two alternatives to creating a Claude Tag Bundle credential, the stored secret that Claude uses for an outside service from Slack. Allow the host when the service needs no credential at all. Add repositories to the Bundle when the service is GitHub. Credentials themselves are managed with the Claude Tag API, which is in beta and offered only to Claude Enterprise organizations.